Sophisticated typography, a professional color system and a polished layout are available for an itinerary in place of default formatting, and the wording of the request is what brings them out. Comparing the desired result to a magazine or an upscale agency acts as the trigger for Claude. Two phrasings that do this are "Make this look like a magazine itinerary" and "Design this like something a high-end travel agency."